# Questions and answers: obligations in MCP completion

Completion is the Model Context Protocol (MCP) utility in which a client sends `completion/complete` and a server returns suggested values for a prompt or resource template argument. Specification version 2026-07-28 divides the duties around it into SHOULD recommendations and MUST requirements.

**What is recommended for servers?**
Four practices carry SHOULD: returning suggestions sorted by relevance, implementing fuzzy matching where appropriate, rate limiting completion requests, and validating all inputs.

**What is recommended for clients?**
Clients SHOULD debounce completion requests that come in rapid succession, SHOULD cache results where that is appropriate, and SHOULD cope gracefully when results are missing or partial.

**Which rules are mandatory for security?**
Implementations MUST validate every completion input, MUST apply appropriate rate limiting, MUST control who can access sensitive suggestions, and MUST prevent completion from becoming a channel for information disclosure.

**Rate limiting and validation appear as both SHOULD and MUST. Which applies?**
Both practices are listed among the server recommendations and again among the security requirements. The security wording is MUST, so an implementation cannot treat input validation or appropriate rate limiting as optional.

**Does client debouncing remove the need for rate limiting?**
No. Debouncing is a SHOULD addressed to clients, while appropriate rate limiting is a separate MUST.

**Is fuzzy matching required?**
It is a SHOULD for servers and is qualified by "where appropriate". Client caching has the same level and the same qualifier.